**Tool search behind a custom `ANTHROPIC_BASE_URL`**

Tool search in Claude Code became on by default behind a custom `ANTHROPIC_BASE_URL` in version 2.1.304. The change came with a fallback for gateways that reject the request: when the gateway answers with a 400 or a 422, Claude Code retries the request without tool search.